Kofi leads a web agency and is bringing in a contractor for a month. The contractor will use Claude Code through the agency's Amazon Bedrock access, and Kofi would prefer to hand over something narrower than a set of AWS credentials.

An Amazon Bedrock API key fits. With it, Claude Code authenticates using a bearer token, a secret string that is presented as the credential, instead of AWS credentials. That token works only for Amazon Bedrock.

The contractor runs `claude`, selects **3rd-party platform** and then **Amazon Bedrock** at the login prompt, and chooses the Amazon Bedrock API key when the wizard asks how to authenticate to AWS. If already signed in, typing `/setup-bedrock` opens the same wizard. The API key is also one of the credential methods in the manual setup for Claude Code on Amazon Bedrock.